An `environment_variable` credential is a type of vault credential in Claude Managed Agents (beta), where a vault is the store of credentials that Anthropic manages for you. Inside the sandbox, the variable holds only an opaque placeholder. The real value replaces that placeholder at egress, the point where the request leaves the sandbox, and the swap happens only on requests to the credential's allowed hosts.